# Worked example: finding spend limit changes with the Claude Compliance API

A finance lead asks which spend limits changed in March in two of the company's organizations. The Claude Compliance API answers this through `GET /v1/compliance/activities`.

**Choosing activity types.** Spend limits show up in two families. Claude Code limits use `workspace_member_spend_limit_created` and `workspace_member_spend_limit_deleted`, which cover a per-member or a workspace-default limit, and `workspace_member_spend_limit_updated`, which records a new amount on a per-member limit. Workspace-level API limits use `workspace_spend_limit_created`, `workspace_spend_limit_deleted` and `workspace_spend_limit_updated` (the amount changed). A related type, `workspace_spend_limit_alert_emails_updated`, records a change to who receives a workspace's spend limit alert emails. All seven go into `activity_types[]`.

**Choosing organizations.** Call `GET /v1/compliance/organizations` to list the IDs, then pass the two you need in `organization_ids[]`. The parameter takes either `org_...` IDs or organization UUIDs, with a maximum of 20 values.

**Choosing the time range.** The `created_at` object holds RFC 3339 bounds. An inclusive start and an exclusive end cover March exactly:

| Field | Meaning | Value |
|---|---|---|
| `gte` | at or after | `2025-03-01T00:00:00Z` |
| `lt` | before | `2025-04-01T00:00:00Z` |

The other two fields, `gt` (after) and `lte` (at or before), give the opposite treatment of each boundary.

**Reading the result.** Matching records arrive in the `data` array. Every record has a `type` field that names the activity and determines which additional fields it contains, so the report code checks `type` before reading anything specific. Grouping by `type` also separates the Claude Code limits from the API limits for the finance lead.